**A teammate wants to paste a permanent key from the AWS Console into a serverless function that calls Claude Platform on AWS. I'm uneasy about that. What other credential can we give the function?**

Give it a short-term API key. Claude Platform on AWS, the Anthropic-operated platform you reach through your AWS account, lets you generate a time-limited key from your AWS credentials, so you don't have to provision a long-lived one in the AWS Console.

This option exists for workloads that must pass a credential along to a separate process. Serverless functions are one typical case. Others are an LLM gateway, or a tool that accepts bearer-token authentication but can't do SigV4 (AWS Signature Version 4 request signing). The process holding the AWS credentials generates the key, and the receiving process uses it to call the API.